A general counsel is deciding whether to let his team use a tool for approval requests. His worry is that a half-checked message about a contract might land in an executive's inbox without a lawyer having read it.

The escalation-flagger skill in Anthropic's commercial-legal plugin (anthropics/claude-for-legal) ends its instructions with a step addressing exactly that. It gives Claude five steps. First, load the Escalation section of the team's practice profile, `~/.claude/plugins/config/claude-for-legal/commercial-legal/CLAUDE.md`. Second, characterize the issue. Third, match it to the escalation matrix, the table of who approves what, and name the approver. Fourth, draft the ask. The fifth reads: "Do not send. Draft it, show it, let the lawyer send." Under these instructions the message is shown to the lawyer, and sending it remains the lawyer's action.